**Matching cache duration to your working pattern**

Someone who works in Claude Code in short bursts, never pausing longer than five minutes, gains nothing from a longer-lived prompt cache and pays more for it, since its writes are billed at a higher rate. Someone who steps away from a session and returns later avoids having the expired start of the request processed again. The second pattern is the one that benefits from the one-hour time to live (TTL).